A game studio is connecting Claude to its internal build dashboard. The infrastructure lead keeps every signing key in the studio's central certificate system and will not copy one into a cluster. A colleague suggests that simply creating their own certificate authority (CA) would be enough.

It would not. For MCP tunnels in Claude Enterprise, keeping the CA key out of the deployment requires your own server certificate. With a setup token, the CA key is in the deployment. With only your own CA, the key is also in the deployment, and the setup component of the tunnel stack (the deployed tunnel software) issues the server certificate.

The studio should choose "your own server certificate". It creates the CA, an Owner or Primary Owner adds it in claude.ai, and the key remains in the studio's certificate system. The studio then issues, checks and renews the proxy's server certificate.